The Authorization Interest Group of the Model Context Protocol (MCP) does not accept SEPs (proposals handled through MCP's SEP process) or extensions; that is out of its scope. Its role is to give feedback and signal support. Sponsorship of a SEP follows the SEP guidelines, and the decision to accept stays with Maintainers and Core Maintainers.